Sofia's room booking tools need a key for the booking API, and she is about to put hers in the setup command for the team's shared repository.

The tools come from an MCP server, a program that gives Claude tools in Claude Code. `claude mcp add --env` saves a key in whichever file the chosen scope writes, and anyone who has that file can read it. At project scope the file is `.mcp.json`, which every clone receives, so keys stay out of it. At user scope the key goes in `~/.claude.json`, outside the repository, and never gets committed with the project:

```bash
claude mcp add --env ROOMS_API_KEY=YOUR_KEY --scope user rooms -- \
  uvx --from "mcp[cli]==2.4.0" mcp run /path/to/server.py
```

`YOUR_KEY` stands for her real key. An existing user entry is removed first with `claude mcp remove rooms --scope user`.